Who decides how much Claude reasons, the developer or the model? The Claude API has a mode for each answer. Letting the model decide is adaptive thinking (`thinking: {type: "adaptive"}`), supported on Claude 4.6 and later models and Claude Mythos Preview, and in Anthropic's evaluations it reliably outperforms the other mode. Fixing the budget by hand, with `thinking: {type: "enabled", budget_tokens: N}`, is called extended thinking.